A logistics company runs a route-planning service on virtual machines. Every machine holds a copied credential for calling Claude, and the engineer who maintains the fleet wants each workload to prove who it is with the identity system the company already operates.

Workload Identity Federation (WIF) on Claude Platform fits this goal. It authenticates workloads to the Claude API with short-lived identity tokens from your own identity provider.

Suppose that provider is SPIRE, the open-source reference implementation of SPIFFE, the CNCF standard for workload identity. SPIRE issues each workload a signed JSON Web Token called a JWT-SVID. The engineer registers the SPIRE OIDC Discovery Provider URL as a federation issuer, then writes a federation rule that matches the workload's SPIFFE ID. The service presents its JWT-SVID to Anthropic's token-exchange endpoint, and a successful exchange returns an `access_token` starting with `sk-ant-oat01-`.